People who could read your shared Claude Code session before may be locked out after you upgrade to a Team or Enterprise plan. The link you sent earlier now obeys the sharing rules of Enterprise and Team accounts: other members of your organization may be able to open it, and a cloud session needs access to its private repositories through a connected GitHub account. This upgraded-plan case concerns links originally shared as **Public**.